Members' personal plugin files in one Claude Enterprise organization can be fetched with a key that is bound to the parent organization above it. This holds for every organization under the parent that has access to the Plugins API, and an entry in the Compliance API Activity Feed is possible but not assured. The key needs `read:org_audit` or `read:compliance_org_data`, and the download request identifies the target organization in the `organization_id` query parameter.